**Q: Do I have to pick a token budget for thinking, or can Claude work out how much it needs?**

Both options exist in the Claude API's beta Messages API (`POST /v1/messages`), though the accepted `thinking` types depend on the model. With adaptive thinking, Claude decides when and how much to think:

```json
{"thinking": {"type": "adaptive"}}
```

With manual extended thinking, the type is `enabled` and you set `budget_tokens`, the number of tokens Claude can use for its internal reasoning. The value must be at least 1,024 and less than `max_tokens`:

```json
{
  "max_tokens": 8000,
  "thinking": {"type": "enabled", "budget_tokens": 2048}
}
```

Thinking tokens count toward the `max_tokens` limit, so leave room in that limit for the answer as well as the reasoning.